**Do I need a different beta to undo a ZDR mark in the Anthropic Python SDK?**

*Marking an end customer's user profile as eligible for zero data retention worked. I assume reversing it needs one of the `user-profiles-` betas.*

No, you pass the beta you marked with, `platform-efs-attestation-2026-11-05`. It's also the same beta method, with `None` as the value of the attestation key:

```python
client = anthropic.Anthropic()

profile = client.beta.user_profiles.update(
    "uprof_011CZkZCu8hGbp5mYRQgUmz9",
    policy_attestations={"efs_edc_20261119": None},
    betas=["platform-efs-attestation-2026-11-05"],
)

print(profile.policy_attestations)
```

Swap in your own `uprof_` ID. Before running this, stop sending that end customer's requests with ZDR, because the call only clears the mark and leaves your requests as they were.